Someone responsible for several agency clients or advertising accounts may ask Claude "how are all my accounts doing". Answering that takes a health check of many accounts at once, and the Supermetrics Ads & Marketing Analytics plugin runs it as a single read-only sweep. The part of the plugin intended for this multi-account question is called `portfolio-analyst`.